Object-level deletion is how Enterprise Frontier Safeguards (EFS, in beta) clears Sealed Safety Data, meaning prompts, responses, and model reasoning encrypted in Anthropic's format, from an Amazon S3 bucket on Claude Platform. Anthropic treats the object as the unit: it deletes one when everything in that object has passed the retention period, which is up to 28 days after the request is sent. Old versions and some objects are kept longer than this rule alone would suggest.